Share projects is a capability in Claude Enterprise custom roles that controls whether a member can share projects with other users, groups, or the organization. Turning it off doesn't change shares that already exist. The new version of projects, which is in beta, can't be shared. A separate capability, Public projects, controls the ability to share projects with everyone in the organization.